Dose-response relationship, time course of effect, target engagement biomarkers and duration of action form a drug's pharmacodynamics entry, written when known. The pharmacokinetics entry, under the same condition, follows the drug through the body. Absorption covers bioavailability by route, time to peak concentration (Tmax) and food effects. Distribution covers volume of distribution (Vd), percent protein binding and tissue distribution. Metabolism covers CYP450 isoforms, active metabolites and drug-drug interaction potential. Excretion covers elimination half-life (t1/2), renal or hepatic route and impairment considerations. Both entries sit in Section 6.1 of protocols from Anthropic's clinical-trial-protocol skill (anthropics/healthcare).